**Advice column: will a shorter legal summary from Claude cut my bill?**

*We summarize 300,000-character subleases on Claude Haiku 5.5. If I ask for terser summaries, how much do I save?*

You can ask. Summary style is controlled through the prompt, which can direct Claude to write more or less, to use heavier or lighter technical terminology, and to treat the document at a higher or lower level.

Two facts limit what you can predict from that change.

First, the agreement you send stays the same size. Anthropic's example prompt, run on its sample sublease, used about 105,000 input tokens on Claude Haiku 5.5 and on Claude Opus 5.5 alike, or around one token for every 2.8 characters. At that rate Anthropic estimates about 108,000 tokens for a document like yours. That exceeds 100,000 tokens, so Haiku 5.5 bills it at long-prompt prices, the higher rates for prompts above that length. For any particular lease, token counting with the model set to `claude-haiku-5-5` tells you which prices apply.

Second, the summary you read is only part of the output. Anthropic's per-summary figures, 3,100 output tokens on Haiku 5.5 and 6,200 on Opus 5.5, count thinking tokens as well.

Measurement answers your question. Take a few of your own leases and summarize them with the current prompt and with the terser one. For each response, multiply the token counts by the model's rates from the Pricing page. Average the cost per prompt version and scale each average to your document count. Output length varies by document and from run to run, so use more than one sample.